When worktree creation for Claude Code is handled over HTTP, the response has to say where the new worktree is located. The created path goes in the response JSON as `worktreePath`, nested under `hookSpecificOutput`. This arrangement dates from March 26, 2026, when Claude Code 2.1.84 added `type: "http"` as a supported type for the `WorktreeCreate` hook.